Client-side fallback rules out both forms of Resumable Messages on Claude Platform. The beta SDK middleware, which retries a refused Messages API request on the next model in your list, can't be combined with `resumption` turned on. It also can't be combined with the automatic resume in the SDK helpers. In Python, the middleware affected by this restriction is `BetaRefusalFallbackMiddleware`.